A token pasted into an MCP server's configuration can carry invisible whitespace at its start or end, and that commonly makes authentication fail. MCP, the Model Context Protocol, is how Claude Code connects to external tool servers. Claude Code detects config values with this hidden leading or trailing whitespace and flags them. The warning shows up in the output of `claude mcp list`, so that command is worth running whenever a connection failure seems tied to a credential or URL.